**Three OAuth flows for Zoom Apps**

The Zoom Apps SDK OAuth reference, part of the partner-built Zoom plugin in Anthropic's knowledge-work-plugins GitHub repository, describes three OAuth flows. Web-based redirect opens a browser and redirects back, and it serves the initial install from the Marketplace. In-Client OAuth shows a popup inside Zoom with no redirect; it is meant for subsequent authorizations, and the reference labels it the best UX. Third-party OAuth goes through an external provider such as Auth0 or Google and applies when the app needs non-Zoom authentication.